**Jumping to a task's latest run from the sidebar**

The session from a scheduled task's most recent run can be opened straight from the Claude Code Desktop sidebar by clicking the row for that task. People on the earlier layout see these rows without enabling anything. On the current layout they must be switched on through **Group and sort** > **Show** > **Scheduled**, and the heading then needs a click because it begins collapsed. The rows, one per task, make up the session list's **Scheduled** group.